Lucia, a mobile developer, gets one prompt rejected in Claude Code. She rephrases, asks something harmless, and is rejected again. A friend at another company says his sessions recover on the very next prompt. Both reach Bedrock through a Claude apps gateway.

The difference is the gateway's `input_tagging` value, which sets where it tags text for an Amazon Bedrock guardrail (Claude Code v2.1.316 or later on the gateway server).

- With `user_messages`, `all_messages`, or `all_messages_and_system`, later prompts in the session can be blocked as well, until the developer removes the blocked prompt. This matches Lucia's case, so she removes the blocked prompt.
- With `last_message`, only the `user` messages since Claude's last reply are tagged. In Claude Code the next prompt can pass, and Claude then receives the blocked prompt as part of the conversation.

Administrators choosing `last_message` should note that a blocked prompt can still reach Claude this way.